An identity engineer at a housing agency is told that employees should reach Claude with the same login they use for other agency systems. His provider is configured for SAML, and he wonders whether that rules anything out. It does not: the **Single sign-on** step of the Claude for Government setup wizard accepts either OIDC or SAML.

A tenant administrator opens the wizard with **Resume setup** in the web portal's tenant view. The step displays a set of values meant for the identity provider. The engineer creates an application in the provider and pastes in whichever of those values apply. Because his provider uses SAML, the provider's metadata XML is then pasted on the wizard's **SAML** tab. An agency using OIDC would instead enter its provider's details and select **Connect**.